**Matching what you send to a block type**

The kind of material being sent to Claude decides which content block to use in a Claude API message. A PDF goes in a document block, marked `"type": "document"`. A JPEG, PNG, GIF or WebP file goes in an image block, marked `"type": "image"`. Written words, such as a question, go in a text block, marked `"type": "text"`. The API reads each block's `type` field to learn what is inside. Here is an image block in Python:

```python
{
    "type": "image",
    "source": {
        "type": "url",
        "url": "https://platform.claude.com/docs/images/vision-example.jpg",
    },
}
```